**Filling in a spec sheet for Claude Mythos 5.1. What are the input types, the output types and the data cutoff dates?**

For input, Claude Mythos 5.1 accepts text and images. For output, it returns text, so you can send a photo of a whiteboard along with a question and receive a written answer.

Two cutoff dates are published, and on this model they coincide. The training data cutoff is June 2026. The reliable knowledge cutoff, meaning the date through which the model's knowledge is most extensive and reliable, is also June 2026. Don't confuse either one with the release date, September 1, 2026. Your sheet should also note that only organizations verified through Anthropic's verification programs can use Claude Mythos 5.1.